**In the StockPilot workshop the evals read agents/starter/agent.py from my disk, so saving the file is enough before re-running them, correct?**

No. The starter agent's config lives on the servers of Claude Managed Agents, and editing `agents/starter/agent.py` locally doesn't update it until you redeploy. After every edit to that file, deploy first and then re-run the evals:

```bash
uv run deploy starter
uv run evals --agent starter
```

The before-agent in the StockPilot workshop works differently. It runs locally on the raw Messages API, so a run with `--agent before` needs no deploy. That agent serves as the read-only reference, while the starter agent is the one whose edits require the deploy step each time.